**Q: Our costs move around a lot. What price is Claude supposed to put on a PO when the last one we paid is months old, or when we've never bought the item before?**

For an item with a price history, the inventory-planner skill in Anthropic's Small Business plugin tells Claude to use the last known price and to say when that price is from. The skill considers a four-month-old price fine to work with. The trouble comes from presenting an old price as current, which sets up a variance argument later. For an item with no known price, the instruction is to leave the field on the purchase order (PO) blank instead of guessing, because the vendor will price it.